Marta maintains a C# desktop app for a tutoring company and wants live video inside her existing Windows forms. Her first question is why she can't simply call Zoom's library from C#.

The UI Integration Guide for Zoom Video SDK Windows, part of the Zoom plugin in the anthropics/knowledge-work-plugins repository, explains that the SDK is native C++. A WinForms app therefore requires a bridge written in C++/CLI, which connects managed .NET code to native code. The guide's WinForms option has three layers:

1. The C# WinForms app, represented by `MainForm.cs`.
2. The C++/CLI wrapper, a class named `ZoomSDKManager`.
3. The native C++ SDK, `videosdk.dll`.

Calls travel from Marta's form through the wrapper to the SDK, and results come back the same way. By contrast, the guide's Win32 option, written in C++, uses the SDK directly with no wrapper.